`rtmsClient.on('transcript', ...)` is the handler that the Zoom plugin's AI Integration guide, in Anthropic's knowledge-work-plugins repository, uses to receive Zoom's built-in transcript over RTMS (real-time media access). Each event carries `text`, `speaker_id` and `is_final`. The handler appends the text to a store under its speaker only when `is_final` is true.

```javascript
rtmsClient.on('transcript', (data) => {
  const { text, speaker_id, is_final } = data;
  if (is_final) {
    transcriptStore.append(speaker_id, text);
  }
});
```